# Interview question: where would you put a Claude token count?

**Prompt to the candidate.** "Our service sends prompts to Claude Sonnet 5.6 and we want to know their size before sending. We run on AWS, and one component uses Managed Agents. What are our options?"

**A strong answer.** "Claude Platform has token counting, which estimates a message's input tokens ahead of the request. I would check the API first and the platform second.

"For the API, the Messages API supports it. Managed Agents is listed as Not available, so that component can't count tokens there.

"For the platform, AWS needs care. Amazon Bedrock (bedrock-runtime) provides counting through Amazon Bedrock's own `CountTokens` API, and that path handles only Claude Opus 4.6, Claude Opus 4.5, Claude Sonnet 4.6 and Claude Haiku 4.5. Claude Sonnet 5.6 is missing from that list. To stay on AWS, I would use Amazon Bedrock or Claude Platform on AWS, since both cover all models."

**Follow-up.** "And if we leave AWS?"

"Four more platforms cover all models for the Messages API: the Claude API, Microsoft Foundry, Claude Models on Google Cloud (Anthropic managed) and Claude Models on Google Cloud (Google managed). Adding the two AWS options brings the total to six."

**What the interviewer listens for.** Weak answers treat Amazon Bedrock and Amazon Bedrock (bedrock-runtime) as one entry, confuse Claude Sonnet 4.6 with Claude Sonnet 5.6, or assume that Messages API features carry over to Managed Agents.